Saving a Claude Enterprise file from the Compliance API under its proper name takes an explicit step. Scripts have two routes: decode the `filename*` value in the `Content-Disposition` header, or read `filename` from the chat messages or Get file metadata response. With curl, pass the name directly, as in `--output "dashboard_mockup_v1.pdf"`. Automatic naming fails because the `filename*` form is not read by `-J`, also spelled `--remote-header-name`.